Two access levels at a podcast network have almost the same name, and the operations team suspects that one is redundant. A developer is asked to put them side by side and show what each allows in Claude.

These access levels are custom roles in the network's Claude Enterprise (claude.ai) organization, and three read-only Admin API endpoints supply the comparison:

- `GET /v1/organizations/rbac_roles` lists the organization's custom roles.
- `GET /v1/organizations/rbac_roles/{rbac_role_id}` reads a single role.
- `GET /v1/organizations/rbac_roles/{rbac_role_id}/permissions` returns the permissions that the role grants.

Calling the third endpoint once for each of the two roles yields the lists to compare. An Enterprise Admin API key with the `read:members` scope is accepted on all three. If the team decides to alter a role, the change has to be made in claude.ai organization settings, since the API cannot modify custom roles.